**Q: Our Zoom integration has been refreshing tokens fine, but now one user's refresh call fails with `invalid_grant`. What happened, and what should the app do?**

According to the Zoom plugin's authentication guide (Anthropic's knowledge-work-plugins repository), `invalid_grant` on a token refresh means the refresh token has expired or been revoked. The refresh token is the credential an app exchanges for a new access token. The user needs to re-authorize, so the app should redirect them to the OAuth flow. The guide detects the case by reading the `error` field of the failed response:

```javascript
try {
  const newToken = await refreshToken(refreshToken);
} catch (error) {
  if (error.response?.data?.error === 'invalid_grant') {
    // Refresh token expired or revoked
    // User needs to re-authorize
    redirectToOAuth();
  }
}
```